A developer on a parcel-tracking backend written in Go uses Claude to turn carrier status codes into friendly messages. She expects the move to the newer API version to be a one-line dependency bump, as minor updates have been, and is unsure whether her source files need edits too.

They do. Version 2.0.0 of Anthropic's Go SDK is the first to use Claude API version `2026-10-21`, and a new major version of a Go module comes with a new import path. The module path is now `github.com/anthropics/anthropic-sdk-go/v2`.

She changes every import of `github.com/anthropics/anthropic-sdk-go` so that it starts with `github.com/anthropics/anthropic-sdk-go/v2`. That includes imports of its packages: `github.com/anthropics/anthropic-sdk-go/option` becomes `github.com/anthropics/anthropic-sdk-go/v2/option`. With the imports rewritten, she fetches the new module:

```bash
go get github.com/anthropics/anthropic-sdk-go/v2
```